**Our integration tests create lots of Claude Managed Agents objects. What teardown call does each type support?**

Teardown needs three branches, because the removal methods depend on the resource:

- **`archive` only:** Agents and Session Threads.
- **`delete` only:** Session Resources, Files, Skills and Memories.
- **Both `delete` and `archive`:** Environments, Sessions, Vaults, Credentials and Memory Stores.

A test agent can't be deleted, so the most teardown can do is call `client.beta.agents.archive`. Confirm the ID before it does: archiving an agent is permanent, with no unarchive. The agent becomes read-only and new sessions cannot reference it. Memory Versions fit none of the branches, since they have only `redact`. Managed Agents is in beta, while the Files and Skills APIs are out of beta.